**Code review: a pull request that adds an MCP server to `.mcp.json`**

A developer wants the whole team to have a translation MCP server in Claude Code. The server, written with the MCP Python SDK, calls a translation service and reads the service's key from the environment variable `TRANSLATE_KEY`. Each developer has a personal key. The pull request says that the file was generated with this command, where `YOUR_KEY` was the author's real key:

```bash
claude mcp add --env TRANSLATE_KEY=YOUR_KEY --scope project translate -- \
  uvx --from "mcp[cli]==2.4.0" mcp run path/to/server.py
```

**Comment 1, blocking.** Project scope saves the server in `.mcp.json`, the file in the root folder that we commit. Combining it with `--env` put your API key in that file, and anyone who clones the repository can read it there. Please don't use `--env` for API keys at project scope.

**Comment 2, requested change.** Add the server without `--env`. Then open `.mcp.json` and fill in the entry's empty `env` field with a reference to the variable:

```json
"env": { "TRANSLATE_KEY": "${TRANSLATE_KEY}" }
```

The committed file then carries only the variable's name, and each developer supplies a key on their own computer.

**Comment 3, for all reviewers.** Read every change to `.mcp.json` with the care you give to code. The file holds commands, and Claude Code runs them on your computer when you start a session in the project. An interactive session normally asks you to approve a repository's MCP server before starting it, but `claude -p` with a single prompt skips that approval and starts project MCP servers right away.